**Worked example: one claim under the fictional Acme Insurance fraud rules**

Acme Insurance does not exist. Its internal auto claims adjudication manual is invented sample data, stored as an asset at `cost_optimization/assets/policy_manual.md` in Anthropic's `anthropics/claude-cookbooks` repository on GitHub. Tracing a hypothetical claim shows how its made-up parts connect. Every number below is illustrative, not real insurance policy.

Suppose a theft claim arrives with no police report, on a policy that began 20 days before the loss.

1. **Scoring.** The point-based fraud rubric gives 2 points for no police report on a theft and 3 for a policy incepted 30 days or less before the loss. A total of 5 falls in the 3–5 band, which requires supervisor review before payment. A score of 6 or higher would require referral to SIU, the manual's unit for fraud referrals.
2. **Mandatory trigger.** If the theft is a total loss and the vehicle's value exceeds $25,000, SIU referral is mandatory regardless of score.
3. **SIU handling.** After referral, the field adjuster must not pay, take a final recorded statement or send a denial without SIU's written concurrence. SIU has 14 calendar days to accept or return the referral.
4. **Examination Under Oath.** A loss above $40,000 with any single 3-point indicator calls for requesting this sworn examination of the insured.
5. **Outside contact.** Only SIU deals with the National Insurance Crime Bureau and law enforcement.
6. **Denial and appeal.** Under the denial procedure, a denial citing the fraud code EXCL-12 goes by certified mail, and a written appeal is allowed within 60 days of the letter date.

The sample manual also describes partial denials, for claims where only a portion is excluded.